**Which claims in an EKS pod's token should my Claude API federation rule check?**

Check two: the subject and the audience. In Workload Identity Federation, the rule's `match` block decides which tokens are accepted. Kubernetes writes the `sub` claim as `system:serviceaccount:<namespace>:<service-account-name>`, and the audience must be Anthropic's, `https://api.anthropic.com`. For a service account named `inference-worker` in the `inference` namespace:

```json
"match": {
  "subject_prefix": "system:serviceaccount:inference:inference-worker",
  "audience": "https://api.anthropic.com"
}
```

The pod has to supply a token carrying that audience, so project a dedicated service-account token for the Anthropic exchange. Don't reuse the default token injected by IAM roles for service accounts (IRSA). Its audience is `sts.amazonaws.com`, and it is meant for AWS API calls.